**Automatic retries need an opt-in and a compatible request**

An agent that changes its tools mid-conversation on Claude Sonnet 5.6 should not count on Claude Sonnet 5 as a retry model, since Claude Sonnet 5 doesn't accept such changes and any fallback model must accept the request it receives. Category-based retries also don't start by themselves. To let the refusal category pick the retrying model (beta, on supported platforms), include two things in the Messages API request: the beta header `server-side-fallback-2026-07-01` and the field `fallbacks: "default"`.